When a change to the Anthropic SDK for Ruby breaks a rule in the repository's `CLAUDE.md`, the reviewer is expected to flag it as "Important" and to quote the rule in question. That instruction opens a list of findings that get reported alongside functional bugs, and a companion list names matters to leave unreported. Both lists are kept in REVIEW.md, the review instructions file of anthropics/anthropic-sdk-ruby on GitHub.